Until you remove it, the transcript of an agent session on Anthropic's managed harness persists, because a session is a stateful resource. That persistence keeps the product outside Zero Data Retention (ZDR). The product is Claude Managed Agents, currently in beta. Its ineligibility has one carve-out, which covers self-hosted Managed Agents (the entire service operated on infrastructure you own) under Legacy ZDR.